**robots.txt and Anthropic's bots**

The robots.txt file is where a website gives "do not crawl" signals to Anthropic's web robots. All three of those robots (ClaudeBot, Claude-User and Claude-SearchBot) respect such signals by honoring the industry standard directives in the file. Honoring robots.txt is one of the principles by which Anthropic collects data from the web, and changing that file is how a site owner opts out of Anthropic's crawling.